"Which model should my request name?" and "What capabilities can I build with?" are different questions, and Claude Platform answers them in different places. Deciding on the value of `model` in a request, such as `Anthropic::Model::CLAUDE_OPUS_5_6` in the Ruby SDK, calls for a comparison of capability and cost, which the Models overview supplies. Finding out about structured outputs, tools, context management or any other Claude capability calls for a full listing to browse, and that listing is the Features overview.